A student working on a document chatbot pastes the question and the retrieved passage into one run-on string, and he can no longer tell where one ends and the other begins when he reads his logs. He wants a tidy layout to copy.

The Claude Academy course on Claude with Google Cloud's Vertex AI shows one in its example of retrieval-augmented generation (RAG), the technique of giving Claude retrieved text together with a question. The example prompt has three parts in a fixed order:

1. An opening instruction: "Answer the user's question about the financial document."
2. The user's question, wrapped in `<user_question>` tags.
3. The retrieved chunk, meaning the piece of the source document found most relevant, wrapped in `<report>` tags.

He can arrange his own prompt for Claude in that order: the instruction first, the tagged question second and the tagged passage last.